Session-window restore is a Code feature that Claude Desktop added in v1.26832.0, released on 2026-08-06. It concerns the Claude Code session windows that are open at the moment the user quits the app. With this feature, those windows reopen the next time the app is launched.